The Papermark plugin brings page-level analytics into Claude. Its Claude marketplace listing says users can review these analytics "to see exactly what buyers and investors are reading." The review is requested in natural language, like the plugin's other functions, and it concerns documents managed through Papermark, whose data rooms are secure workspaces for deal teams.